To reconstruct how a document evolved over a Claude Enterprise chat, group its revisions together. The assistant can revise one versioned document (code or Markdown, for example) across several turns, and the Claude Compliance API reports it in the `artifacts` array of messages where it was generated or updated. In Python:

```python
history = {}
for message in response["chat_messages"]:
    for artifact in message.get("artifacts") or []:
        history.setdefault(artifact["id"], []).append(artifact["version_id"])
```

The grouping works because every revision shares the artifact's `id` and has its own `version_id`.